# Timeline of a Machine Rebuild for a Claude Office Add-in User

The `export-data` command of the `claude-for-msft-365-install` plugin, in Anthropic's anthropics/financial-services GitHub repository, exists for this sequence. The Claude Office add-in's chat history, uploaded skills, MCP registrations, memory and settings live in browser storage on the user's own machine, with no backup at Anthropic and no way for Anthropic to restore them into the add-in.

**Before the rebuild, first pass.** The administrator runs the platform's script with no arguments: `scripts/export-addin-data.sh` on macOS or `scripts/export-addin-data.ps1` on Windows. It only prints what it found. The scripts are read only throughout, touching nothing in Office and writing solely to a folder the administrator names.

**Before the rebuild, second pass.** The script runs again with an output folder. The copy it produces contains conversation text, the add-in's sign-in credentials from local storage, and connector tokens from the `claude-mcp-gateways` database. That database is its own folder on macOS and part of the `.indexeddb.leveldb` folder on Windows, so deleting the local storage folder does not strip every credential. On Windows the `Local Storage` folder may also carry other add-ins' and sites' credentials.

**Last step before the wipe.** The example destinations, `~/claude-export` and `$env:USERPROFILE\claude-export`, are inside the user's profile on that same device. The export has to be moved off the device, to storage only the people who need it can read, or the rebuild erases it together with the original.

**After the rebuild.** The user signs in again regardless of what the export holds. Copying the export's folders back over Office's storage will not work: the layout is relabelled for readability, while the real paths are nested under salted hashes on macOS and `…\2\[n]\EBWebView\Default\` on Windows.